**Q: My guess is that most nonprofits using Claude are tiny shops, not big international NGOs. Is that right?**

That matches Anthropic's figures. On October 26, 2026, when it released the Claude for Nonprofits plugin, Anthropic said more than 25,000 nonprofits were using Claude in their work. It described most of them as small, local operations, and reported that more than 75% had fewer than 10 Claude seats. Anthropic also said it expected the plugin release to have its biggest impact on exactly these small, local organizations.